Before wiring anything into his automation platform, a contractor named Rhys likes to try an endpoint from the terminal. Today he needs to read a client's organization invitations through the Claude API and wants to know which headers to send.

Anthropic's example call for List Invites (`GET /v1/organizations/invites`, in the beta organization API) uses two headers and no query parameters:

```bash
curl https://api.anthropic.com/v1/organizations/invites \
    -H 'anthropic-version: 2026-10-21' \
    -H "Authorization: Bearer $ANTHROPIC_API_KEY"
```

The `anthropic-version` header is an optional string on this endpoint, and the example sets it to `2026-10-21`. The `Authorization` header carries the key as a bearer token, read from the `ANTHROPIC_API_KEY` environment variable. That header is in double quotes so that the shell expands the variable. A `200` response contains the invites in `data`, along with `first_id`, `last_id` and `has_more`.